**Square Payouts in the month-end-prep skill**

Payouts is Square's name for its settlements, and each payout covers 1–2 business days of sales, according to the settlements reference in the month-end-prep skill of Anthropic's Small Business plugin. The reference lists four key fields from the Square Payouts API:

- `id`: the payout ID
- `arrived_at`: the date the funds landed in the bank account
- `amount_money.amount`: the net payout in cents
- `status`: only `PAID` is used for reconciliation